# Freshness and authority compared in the knowledge-synthesis skill

Anthropic's enterprise-search plugin does not treat all search results as equally trustworthy. Its knowledge-synthesis skill has Claude assess confidence on two scales. Freshness measures how recent a result is, and authority reflects the kind of source it came from.

**Freshness** has four bands:

| Recency | Effect on confidence |
|---|---|
| Today or yesterday | High for the current state |
| This week | Good |
| This month | Moderate, since things may have changed |
| Older than a month | Lower, flagged as potentially outdated |

**Authority** covers eight source types:

| Source type | Level | Reason given |
|---|---|---|
| Official wiki or knowledge base | Highest | Curated and maintained |
| Shared documents (final versions) | High | Intentionally published |
| Email announcements | High | Formal communication |
| Meeting notes | Moderate-high | May be incomplete |
| Chat messages (thread conclusions) | Moderate | Informal but real-time |
| Chat messages (mid-thread) | Lower | May not reflect the final position |
| Draft documents | Low | Not finalized |
| Task comments | Contextual | Depends on the commenter |

The two scales can rate one result differently. A mid-thread chat message posted today sits in the top freshness band but is lower in authority. A wiki page last touched two months ago has the highest authority yet falls in the oldest freshness band.

The type of question changes how much recency counts. For status queries, the skill tells Claude to weight freshness heavily. For policy or factual queries, freshness matters less. The same tool can also land at different authority levels depending on the state of the content: documents are high when final and low when in draft, and chat ranks higher at a thread's conclusion than in its middle.